**Q: A teammate claims Anthropic's coding benchmark proves the advisor pattern is a clear win. Does it?**

The result is more modest than that. On an internal agentic-coding benchmark, Claude Opus 5.5 at `high` effort ran the loop and consulted a Claude Fable 5.1 advisor. The pairing scored 90.1%, which is 1.7 points above Claude Opus 5.5 alone at the same effort. It cost $2.92 per attempt, about 2.1 times the cost without the advisor.

That gain sits at the edge of run-to-run noise. The pairing also lands about on Claude Opus 5.5's own effort curve, so the advisor bought roughly what more effort buys. This was the only measured pairing in which the advisor was consulted often.